On release day, Arjun, who maintains an open-source charting package, needs a summary of everything committed since the previous version was tagged, and he would rather not paste the git history by hand. The example `release-notes` skill in the claude-code-setup plugin's skills reference collects that history itself. Its frontmatter and context lines read:

```yaml
---
name: release-notes
description: Generate release notes from commits since last tag
disable-model-invocation: true
---

## Recent Changes
- Commits since last tag: !`git log $(git describe --tags --abbrev=0)..HEAD --oneline`
- Last tag: !`git describe --tags --abbrev=0`
```

A command in backticks after an exclamation mark is run before the skill, and its output replaces the placeholder. The first line injects the commits made since the last tag, and the second injects the last tag itself. Because `disable-model-invocation: true` is set, Arjun invokes it with `/release-notes`; Claude cannot start it unprompted.